**A review to finish before the fleet updates**

Lucas is planning an update of Claude Desktop on third-party (3P) for a construction firm that manages the app from the Enterprise Admin Console. Claude may act only on the sites the firm allows. That list has grown over time, and several entries never worked in the built-in browser because the firm's allowed egress hosts leave them out.

Those entries matter from Claude Desktop 20.12914.0 on. In that version or later, Claude can open the allowed sites in the built-in browser even if the allowed egress hosts leave them out.

Lucas reviews the allowed sites before devices update to 20.12914.0 or later. In **Organization settings** on claude.ai, he opens **Capabilities** in the **Desktop 3P** section and clicks **Manage site permissions** under **Browser site permissions**. Claude in Chrome uses the same permissions, so his edits affect the extension too.